**The Activity Feed response has `has_more` and `last_id`. How do those fit together when I read Security posture activities on a timer?**

`has_more` says whether to continue, and `last_id` is the cursor to continue from. Every run against the Compliance API Activity Feed begins without a cursor. Here `query` holds the `activity_types[]` filter, `created_at.gte`, `order=asc` and `limit=5000`:

```text
cursor = null
loop:
  if cursor is null:
    page = GET /v1/compliance/activities?{query}
  else:
    page = GET /v1/compliance/activities?{query}&after_id={cursor}
  for activity in page.data:
    if activity.id is not in stored_ids:
      store(activity)
      add activity.id to stored_ids
  if not page.has_more: break
  cursor = page.last_id
```

With `order=asc`, sending `last_id` back as `after_id` fetches the next page of newer activities. The `stored_ids` check is required, because consecutive runs cover overlapping time.